An open-source maintainer, Yuki, has a contributor's change waiting and wants a second pair of eyes that checks more than whether it compiles. The `/review` command in Anthropic's knowledge-work engineering plugin, part of the `anthropics/knowledge-work-plugins` repository, gives a structured code review covering security, performance, correctness and style. There are three ways to hand over the code: share a link to the pull request, paste a diff, or point to files. With a link, the command looks like this:

```
/review https://github.com/org/repo/pull/123
```

Later that week Yuki has some uncommitted edits with no pull request at all, so she pastes the diff instead and gets the same four-part review.